**How to take part in the MCP File Uploads Working Group**

This Model Context Protocol (MCP) group defines how tools and elicitation requests declare file inputs, which lets hosts offer native file pickers and send the chosen file's content to servers.

**1. Find the group.** Den Delimarsky of Anthropic leads it. Discussion happens in the Discord channel `#file-uploads-wg` and in a 30-minute working session held biweekly for technical discussion and proposal review.

**2. Aim at a success criterion.** The group measures itself by four outcomes:
- an accepted SEP (a proposal to change the MCP specification) that defines the file input descriptor and the wire encoding;
- reference implementations in two or more Tier-1 SDKs, with the TypeScript SDK planned first;
- one or more production hosts rendering a native file picker from the descriptor;
- conformance tests that cover the new schema keyword.

**3. Raise open design questions there.** Streaming, chunked transfer, and presigned upload URLs are approaches the group may evaluate. Their placement in the initial SEP or a later one is left to the group's judgment and is not fixed by the charter, so an argument for either timing is addressed to the group.

**4. Know who approves what.** Working group consensus settles technical design within scope. An additive change to the spec goes from working group consensus to Core Maintainer approval. A breaking or fundamental change takes those same two steps and also needs wider review. Expanding the group's scope requires approval from the Core Maintainers.